On a brewery's single Linux server, several containerized apps each keep a folder called `data`. One of them belongs to the breached software that linked Claude to the batch-tracking system, and the developer is nervous about erasing the wrong folder from the wrong working directory.

For a compromised MCP tunnel in Claude Enterprise deployed with Docker Compose, deleting the stored credentials means deleting the install's `data/` directory, and doing it by full path protects other directories with that name:

```bash
sudo rm -r /path/to/mcp-tunnel/data
```

Replace the path with the install's own deployment directory. Removing `data/`, which can hold the private key of the certificate authority (CA) or server certificate, keeps a new install from using that CA again. If the security team needs evidence, one copy goes into encrypted offline storage before the command runs, and that copy is kept.